A ski resort's concierge app routes quick questions to Claude Haiku 4.5, and its developer would like to try Claude Mythos Preview for itinerary building. Guests keep one chat for a whole holiday, so old turns need automatic condensing. The resort is comparing Claude Models on Google Cloud (Google managed), Microsoft Foundry (hosted on Anthropic) and Microsoft Foundry (hosted on Azure).

Threshold compaction, a beta feature, summarizes older context at a token threshold. On all three platforms it comes through the Messages API, and neither Claude Haiku 4.5 nor Claude Mythos Preview is among the supported models on any of them.

Claude Haiku 5.5 is supported on all three, so it can take the quick questions. Claude Mythos Preview has threshold compaction on the Claude API. Messages API requests need the `compact_20260112` edit and the beta header `compact-2026-01-12`.